**Q: What does an "Invalid status" error mean when I call `client.join(payload)` in the Zoom RTMS SDK, and what should I do about it?**

It means the SDK is still cleaning up from a previous session. The RTMS troubleshooting guide in the partner-built Zoom plugin of Anthropic's knowledge-work-plugins repository suggests catching the error and retrying the join after a delay. Its example checks the error message and waits 2 seconds before joining again:

```javascript
try {
  client.join(payload);
} catch (error) {
  if (error.message?.includes('Invalid status')) {
    console.warn('SDK cleaning up, retrying in 2s');
    
    setTimeout(() => {
      client.join(payload);
    }, 2000);
  }
}
```